The logging column for "reasoning share" stays empty in a tax-estimate helper for freelancers. Its developer streams Messages API responses, records usage numbers from the first event of each stream, and wants to see how much of the billed output went to thinking instead of the visible answer.

The number she wants is `usage.output_tokens_details.thinking_tokens`. The Messages API response gained this field on May 27, 2026, with no beta header required. It reported how many of the billed output tokens were extended thinking.

Her logger looks in the wrong place. When streaming, the breakdown appeared only on the final `message_delta` event, and no earlier event carried it. The logger has to wait for that last `message_delta` and read `thinking_tokens` from there.